Two parties shape tool use in Claude Managed Agents, which is in beta. Claude uses built-in tools autonomously while a session runs, for example running a shell command or searching files. The developer sets which of those tools are on offer in the first place. That choice lives in the agent configuration, in the array named `tools`, which can hold an entry like this one for the built-in toolset:

```json
{ "type": "agent_toolset_20260401" }
```